OpenTelemetry tracing supports twenty models on Claude Platform. The Fable models are `claude-fable-5-2`, `claude-fable-5-1`, and `claude-fable-5`. The Mythos models are `claude-mythos-5-2`, `claude-mythos-5-1`, `claude-mythos-5`, and `claude-mythos-preview`. The Opus models are `claude-opus-5-6`, `claude-opus-5-5`, `claude-opus-5`, `claude-opus-4-8`, `claude-opus-4-7`, `claude-opus-4-6`, and `claude-opus-4-5-20251101`. The Sonnet models are `claude-sonnet-5-6`, `claude-sonnet-5-5`, `claude-sonnet-5`, and `claude-sonnet-4-6`. The Haiku models are `claude-haiku-5-5` and `claude-haiku-4-5-20251001`.